**We already run a company CA. Wouldn't it be simpler to hand that to the MCP tunnel than to mint another one?**

Don't do that. When you supply a certificate authority (CA) and its key to a Claude Enterprise MCP tunnel, the key ends up inside the deployment. On Kubernetes, anyone able to read the namespace's Secrets can read it. On Docker Compose, the same goes for anyone who can read the `data/` directory. Supplying the company CA would expose its key to all of those people.

Leave the company CA out entirely. Create a CA for this one tunnel, in a new, empty directory, and later move its `ca.key` from that directory to your secrets manager.